**Q: I'm scripting the registration of an `inline` Claude federation issuer from our JWKS file. What exactly goes into `keys`?**

Extract the `keys` array from the JWKS document (the file that lists your identity provider's public keys) and pass that array of JWK objects. Passing the whole wrapper object around the array is the wrong shape.

```
{ "type": "inline", "keys": [...] }
```

In this Workload Identity Federation mode, Anthropic makes no outbound request, and `issuer_url` is used solely for comparison with the JWT's `iss` claim.

Plan to run the update again at every rotation. Inline keys have no automatic refresh, so when the identity provider changes its signing keys, all token exchanges fail signature verification until the issuer configuration holds the new JWKS.